If Claude returns a topic tree when the goal was a view of the debate among a set of papers, the likely cause is the prompt. Saying only "organize these papers" tends to sort them by subject. Getting tension lines, which show where groups of papers conflict, requires asking Claude who agrees with whom and where the disagreements lie. That phrasing tells Claude to cluster by argument when it maps the literature review.